Queued `!` shell commands in Claude Code, such as `! npm test` entered while Claude works, can be taken back with `Up` only under two conditions: the input box is empty, and nothing else is queued. When both hold, Claude Code takes them back and switches the input box to shell mode, the mode for running commands directly. If either condition fails, the commands stay in the queue, listed with their `!` prefix, and run after the turn ends.